**Post-incident review: the terminal assistant that stopped printing**

*Summary.* A command-line assistant written with the Anthropic Ruby SDK streams Claude API responses from `claude-opus-5-6`. After a logging change, users saw a blank screen where the answer should have been.

*The change.* A usage log line was placed directly after `stream = client.messages.stream(...)`:

```ruby
log(stream.accumulated_message.usage.output_tokens)
stream.text.each { |text| print(text) }
```

*Cause.* A Ruby stream object has three readers: `stream.text` for text pieces, `stream.each` for raw and helper events, and `stream.accumulated_message` for the completed message. The last of these waits until the stream finishes. By the second line the stream was already consumed, and in that state `stream.text` yields nothing, so the block never had any text to print.

*Fix.* The expression for the token count was correct. `usage.output_tokens` on the accumulated message is where the final output count lives, available after the stream ends. Only its position had to change:

```ruby
stream.text.each { |text| print(text) }

message = stream.accumulated_message
log(message.usage.output_tokens)
```

*Follow-up.* The team also wants to log the arguments of tool calls on requests created with `tools:`. A proposal to join the streamed `partial_json` fragments and parse them was dropped, since the SDK already supplies the parsed result. The logging goes after the text loop, using the same `message`:

```ruby
message.content.each do |block|
  log(block.input) if block.type == :tool_use
end
```

*Action item.* Reviewers now check that `stream.text` precedes `stream.accumulated_message` wherever both appear. (`log` is the application's own method.)